**Keeping unpushed commits in a new Claude Code worktree**

A developer whose unpushed commits are missing from a newly created worktree is seeing the default that Claude Code 2.1.133 (May 7, 2026) introduced. From 2.1.128, `EnterWorktree` had branched from local `HEAD`; 2.1.133 returned it to `origin/<default>`. The choice between those two bases is configurable and covers `--worktree`, `EnterWorktree` and agent-isolation worktrees alike. The setting is `worktree.baseRef`, whose default `fresh` uses the remote branch, while `head` uses the local one:

```
worktree.baseRef: "head"
```